Kwame, a platform engineer at a game studio, labels his Claude apps gateway telemetry with a readable team name, `Mobile Games`, and a cost center number. On the next deploy the gateway refuses to start.

Both values break the rules for `telemetry.resource_attributes` in `gateway.yaml`. A value has to be printable ASCII, can't contain a space, and can't contain any of `, ; = \ " %`. A number, `true`, or `false` has to be written in quotes. The startup error names the label that failed, which shows him where to look.

He removes the space and quotes the number:

```yaml
telemetry:
  forward_to:
    - url: https://otel-collector.internal.example.com
  resource_attributes:
    service.namespace: mobile-games
    cost.center: "4100"
```

The quotation marks around `4100` are YAML syntax and not part of the value. This key requires Claude Code v2.1.281 or later on every gateway replica.